**No account yet, but adding the connector anyway**

Newcomers who add a connector in Claude may never have registered with the application behind it. A developer can let them register on the spot using Claude, through the feature known as sign-up from a connector. Because this is one part of signing in with Claude, the Beta Service caveats apply: the software is prerelease, may be unsuitable for production, and is subject to changes in behavior, endpoints and parameters.